A containment scope built on data that ends before the event is wrong in the dangerous direction, so a stale inspection export, or one that misses the run in question, has to be disclosed at the top. Missing traceability gets its own treatment: with no lot on record, the count of suspect parts grows, and an explanation of why it had to grow comes with it. Both rules belong to `ncr-writeup`, the Claude for Manufacturing skill that writes nonconformance reports.